`invention-intake`, a skill in the ip-legal plugin of Anthropic's claude-for-legal repository, puts an invention disclosure through six screens. They are novelty signals, obviousness flags, § 101 eligibility, public disclosure / bar dates, detectability, and strategic value. For each one, the skill has Claude record a verdict of ✓, 🟡 or 🔴 together with a single line of reasoning.